**Model IDs, lifecycle and access on Claude Models on Google Cloud (Anthropic managed)**

Claude Models on Google Cloud (Anthropic managed) identifies models with the same IDs that the Claude API uses; Claude Opus 5.6, for instance, is `claude-opus-5-6` on both. The offering also follows the Claude API's lifecycle schedule, so the Claude API's model deprecation dates apply to it. If a request names a model that your Anthropic organization doesn't have access to, the response is a 404 `not_found_error`.